A grader audit is the first response to a persistent failure in an eval for a Claude-powered app. The grader is the component that scores each case. When a case fails every round, suspect the grader before grinding prompt content at the failure. Grading can change conclusions substantially: in one measured case, re-grading shrank a claimed +9-point win to +3.